**Q: I assumed Update Plugin was purely a rollback tool. Does it do anything if I pass a newer version, or the one that's already live?**

It handles all three cases. In the Plugins API for Claude Enterprise organizations, the outcome of `POST /v1/organizations/plugins/{plugin_id}` depends on the version given as `served_version_id`:

- An earlier version rolls the Plugin back.
- A later version starts being served, which is how you release one that was stored without being served.
- The version already served gets pinned, and what members receive stays the same.

Every one of these pins the served version, so later uploads through the API stop changing what is served. Even the third case has a lasting effect, because pinning cannot currently be undone in the API or in claude.ai.